**Our service still calls `claude-sonnet-4-20250514` and `claude-opus-4-20250514`. Did those get an end date?**

Both did. On April 14, 2026, Anthropic announced the deprecation of Claude Sonnet 4 (`claude-sonnet-4-20250514`) and Claude Opus 4 (`claude-opus-4-20250514`). Deprecation is the advance notice that a model will be retired, and retirement on the Claude API was scheduled for June 15, 2026 for the two models together.

Each model has its own recommended successor. Workloads on Claude Sonnet 4 should migrate to Claude Sonnet 4.6, and workloads on Claude Opus 4 should migrate to Claude Opus 4.8. The version numbers of the two targets differ: 4.6 for the Sonnet line, 4.8 for the Opus line.